**Session went idle with `requires_action` in Claude Managed Agents. Crash? Timeout?**

If the tool being called is under the `always_ask` permission policy, it's neither: the session is waiting for your approval. That policy makes the session emit `session.status_idle` with `stop_reason.type` set to `requires_action`, and it stays paused until your client sends a `user.tool_confirmation` event:

```json
{ "type": "user.tool_confirmation", "tool_use_id": "sevt_abc123", "result": "allow" }
```

You can hit this without having chosen the policy, because `always_ask` is the default for MCP toolsets (`mcp_toolset`, the tools exposed by connected MCP servers). An `auto` call that pauses looks the same. One exception applies to async tools: only the call asking for confirmation waits, and `session.status_idle` might not come.